**Events tab**

The **Events** tab belongs to the Inspector, the side panel that the `d` key toggles in the Console session viewer for Claude Managed Agents. It lists the session's raw events in server order and shows the JSON for each event. A **Deltas** view inside the tab covers messages that streamed while the page was open. The viewer is restricted to Developers and Admins.